The forward proxy that you set up for a Claude Enterprise MCP tunnel is used by just one class of traffic: the tunnel stack's connections to Anthropic. Those are the tunnel client's connections to `elm.relay.anthropic.com` and `maple.relay.anthropic.com` and the setup component's connections to `api.anthropic.com`. Ask your network team to allow them on any forward proxy. The request is needed whether the forward proxy intercepts TLS or not.